**`mid-conversation-tool-changes-2026-07-01` and when it can be dropped**

`mid-conversation-tool-changes-2026-07-01` is one of two beta headers that enable mid-conversation tool changes in the Claude Messages API. It becomes redundant once a request sends `inline-tools-2026-09-15`, because that header handles adding and removing tools by reference as well as defining tools by value. Where a platform accepts both, Anthropic recommends `inline-tools-2026-09-15`. Amazon Bedrock and Claude Models on Google Cloud (Google managed) are listed only for `mid-conversation-tool-changes-2026-07-01`.